**What problem thinking solves**

Thinking on Claude Platform addresses a consequence of how responses are generated. A model such as Claude Sonnet 5.6 writes one token at a time, a token being a word or part of one. With no thinking step, the opening words already belong to the answer, and there is nowhere to test an idea or catch a mistake first. Thinking supplies that space. The largest gains go to tasks with several steps, including debugging, analysis and agent work.